"Check the file we just produced" fails as a delegated task in Claude Managed Agents (beta), because the subagent never saw the exchange in which that file came up. The file itself is reachable, since the agents in a multiagent session use a common container filesystem. What the subagent lacks is the location. Conversation history is kept per thread, the context-isolated stream that each agent runs in, and for that reason the lead agent writes both input and output paths into every brief.